# Design note: making a collector reachable for Claude API telemetry export

The Claude API delivers OpenTelemetry spans to a telemetry destination over OTLP/HTTP. These rules shape how the collector has to be exposed.

**The delivery URL is predictable.** The destination's `endpoint_url` is a base URL, stored and returned exactly as registered. With `traces.endpoint_url` null, the API appends `/v1/traces` to that base. With `traces.endpoint_url` set, the API posts to that full URL instead.

**That URL must answer without redirecting.** The API doesn't follow redirects under any circumstances. The first 3xx response disables the destination immediately, with `state.reason` of type `redirect`. A collector that takes traces on another path should be registered through `traces.endpoint_url` rather than reached through a redirect.

**The hostname must resolve to a public address.** The API treats an address as invalid if DNS reports that the hostname doesn't exist or has no address, or if the address is reserved or not publicly routable. Loopback, link-local, private-network and cloud-metadata addresses are examples. No connection is made to such an address, and the delivery is retried a bounded number of times, as after a timeout. A lookup that times out or hits a DNS server failure is classed separately, as a temporary DNS failure.

**Error reports are terse.** `delivery_health.traces.last_error` gives messages like `redirect (status 301)`, `HTTP error (status 503)`, `invalid address`, `temporary DNS failure`, `TLS failure`, `timeout` or `connection failure`. It omits the endpoint's response body, header values, network addresses and TLS details. The text `invalid address` doesn't distinguish a missing hostname from a non-public address, so both causes need checking.